**Q: Where do attorney-only or privileged notes go? Comms log?**

No. In the legal-clinic plugin of Anthropic's claude-for-legal GitHub repository, the `/client-comms-log` skill keeps a per-case record of client contacts, and handling privileged or attorney-only notes is on its list of things it does not do. A student who needs to record strategic thinking is directed to the case's internal analysis file, not the communications log. Log entries do have a Notes field, but the examples the skill gives for it are observations about the contact: the language used, the emotional tone, or a family dynamic the student noticed.